# Code review: a draft hook for rule 4 of `secure-api-review`

A teammate proposes this body for a Claude Code `PostToolUse` hook, a command that runs after each matching `Edit` or `Write`. It is meant to back rule 4 of Claude Academy's example skill: fields tagged `pii` must never appear in logs or error messages. The variable `file` already holds the edited path.

```bash
"$CLAUDE_PROJECT_DIR"/scripts/check-endpoints.sh "$file"
exit 0
```

**Keep the script choice.** `scripts/check-endpoints.sh` is the script that the skill names and the pull request check runs, so the hook is right to call it too.

**Add a scope.** The draft runs for every edited file, while build-phase hooks should be fast and scoped to the file that changed. A `case` statement exits 0 for anything other than an endpoint, and its leading `*/` covers both the repo and a worktree:

```bash
case "$file" in
  */claims-api/routes/*.py) ;;
  *) exit 0 ;;
esac
```

**Report the failure.** The draft exits 0 even when the check fails. Exit code 2 is what puts a message in front of Claude. After entering the file's checkout, capture the output and send it to stderr:

```bash
cd "${file%/claims-api/routes/*}" || exit 2
if ! found=$("$CLAUDE_PROJECT_DIR"/scripts/check-endpoints.sh "${file#"$PWD"/}"); then
  echo "secure-api-review rule 4: a pii field reaches a log or an error message." >&2
  echo "$found" >&2
  exit 2
fi
```

**Expected output.** With these changes, an edit that logs a customer's name gives Claude the rule plus the file, line and field:

```text
secure-api-review rule 4: a pii field reaches a log or an error message.
claims-api/routes/status.py:10: policy_holder_name
```